Updating GitHub Actions workflows, along with other configuration files for continuous integration, was something Anthropic planned to let Claude do through the Claude Code GitHub Action. During the action's beta, its roadmap to `v1.0` recorded this plan under the name "Ability to modify workflow files". The roadmap lives in the anthropics/claude-code-action repository and reflected the maintainers' vision at the time, open to revision as feedback and priorities shifted.